State-changing commands get a dedicated safeguard in the autonomy block, the system prompt addition that lets Claude Fable 5.1 proceed without asking permission for requested work on the Claude API:

```text
Before running a command that changes system state (such as restarts, deletes, or config edits), check that the evidence actually supports that specific action. A signal that pattern-matches to a known failure may have a different cause.
```

The test concerns the particular action about to run. Resemblance to a familiar failure is not enough, so the model is told to confirm support for that exact restart, delete, or edit first.